A university student building a Windows program for a course project wants it to drop straight into a Zoom call, and he wonders whether he can write the joining code first and deal with credentials later. The Windows Meeting SDK authentication guide in the Zoom plugin (a Claude plugin in Anthropic's knowledge-work-plugins repository) puts the order the other way round: authentication is the first required step before joining meetings. The guide also names the method. Meeting SDK apps use JWT authentication, where JWT stands for JSON Web Token. In the guide's C++ example, the token is held in a `std::wstring` and passed to the SDK through `SDKAuth`. In the guide's sequence, creating the meeting service and joining come only after the `onAuthenticationReturn` callback has arrived, so the student writes the authentication code first.